**Q: I'm following the TypeScript MCP weather example. If a state has no weather alerts right now, `get_alerts` should throw, right? There's nothing to return.**

It shouldn't. The `get_alerts` tool in the Model Context Protocol weather server treats a state with no alerts as a normal result. The text for the model, in `content`, says `No active alerts for ${stateCode}.`, and the JSON for applications, in `structuredContent`, carries an empty `alerts` list:

```typescript
const text =
  alerts.length === 0
    ? `No active alerts for ${stateCode}.`
    : alerts.map(formatAlert).join("\n---\n");

return {
  content: [{ type: "text", text }],
  structuredContent: { alerts },
};
```

Here `stateCode` is the uppercased two-letter state code, and `formatAlert` turns one alert into text. The tool does throw when the request to the weather service fails.